**Claude button markup: an anchor with an inline logo**

A Claude button in Claude Platform OAuth (beta; behavior can change) is an `<a>` element with the class `claude-button`, placed at the spot in the page where the button should appear. The element contains the logo as SVG, followed by the words:

```html
<a class="claude-button" href="/claude/billing/link">
  <svg xmlns="http://www.w3.org/2000/svg" viewBox="0 0 24 24" width="20" height="20" aria-hidden="true">
    <!-- logo path, omitted here -->
  </svg>
  Link your Claude organization
</a>
```

Since the logo sits inside the markup, the button needs no Anthropic host in the page's Content Security Policy. The `href` points to the app's own back-end route.